**Q: New to Claude Code here. Is there any way to keep an eye on how much of my plan's limit I've burned through while I work?**

A custom status line can show that. The status line is a bar at the bottom of Claude Code that runs your script, passes it session data as JSON on stdin, and displays the output. That JSON can include a `rate_limits` object, which supports two kinds of display: usage against your claude.ai subscription rate limits, or spending against a spend limit set on a Claude apps gateway.

The object isn't always there. It appears only for claude.ai Pro, Max, and Ultra subscribers or behind a Claude apps gateway with spend limits, and not until the first API response has come back. Write your script to cope with its absence.